No type in the SDK for the request parameter you need? Every request in the beta Anthropic Rust SDK is typed, but you can still send the Claude API a parameter outside those types. Give the parameter's name as a string along with its value, here `true` for a stand-in name, and pass the updated params to `create()`. The method that does this is `extra_field()`:

```rust
let params = params.extra_field("new_parameter", true);
let message = client.messages().create(params).await?;
```